**Is a user message plus a system message always refused during `requires_action`?**

*I learned that a Managed Agents session paused for tool input only takes a `system.message` right behind a tool result. My session has async tools. Am I bound by that too?*

Your session falls under an exception. In Claude Managed Agents (beta), a session with async tools, where the agent calls its tools from scripts that it writes, can accept a `user.message` with a `system.message` after it while idle with a `requires_action` stop reason. The order is user event first, system event second.

The general rule is the one you learned: in that state a `system.message` must trail a tool result event in the same request, and the API rejects it alone or with a `user.message` until the pending tool events are resolved. The primary model must still support `system.message`.